A quality control analyst suspects that a warm, humid afternoon shifted some results. His instrument logs room temperature, humidity and column temperature, and he wants these kept in the standardized output.

The Field Classification Guide in the instrument-data-to-allotrope skill of Anthropic's bio-research plugin treats these as environmental conditions, meaning ambient or controlled parameters during measurement. In the Allotrope Simple Model (ASM), conditions that affect measurement quality go in `device-control-document` or in technique-specific locations.

Room temperature maps to `ambient-temperature` (the guide's example is 22.5°C) and humidity to `ambient-relative-humidity` (45%). Column temperature uses `compartment-temperature` (30°C), and sample temperature uses `sample-temperature` (4°C). Electrophoresis temperature is the exception in the guide's table: it has no general field name there and is marked as technique-specific, with 26.4°C as the example. The analyst's three logged values all have named fields.